# Claude Tag administration: questions and answers

**Can Claude join new Slack channels without someone adding it each time?**
Yes, for public ones. Channel name rules, found in the Claude Tag admin settings at `claude.ai/admin-settings/claude-tag`, are patterns on channel names. A rule can join Claude automatically to new public channels that match. The same feature can also block Claude from matching channels or attach a bundle (a set of connectors, domains, repositories, plugins, and instructions) to all of them.

**Claude's permission checker keeps stopping an action we are happy with. What fixes that?**
Add an auto mode allow rule in the same admin settings. You write it as a plain sentence, and it pre-approves an action that the checker would otherwise flag or stop in sessions on a given scope, meaning a channel, a workspace, or the organization.

**A finance colleague wants to see where spend is heading. Where should they look?**
Send them to `claude.ai/analytics/claude-tag`. Anyone able to view the Analytics dashboard can open it to see trends, projections, and reports for each channel. Because the page is read-only, they can't alter anything from it.

**Why is there no session retention control on the Claude Tag admin page?**
It is kept under Organization settings > Data and privacy, at `claude.ai/admin-settings/data-privacy-controls`, with the name **Retention period for Claude Tag sessions**. On the Enterprise plan, two kinds of people can change it: Owners, and members with a custom role whose **Privacy** is set to **Can manage**.